A white-label survey-analysis product gets a separate AWS account for each customer, all created by a bootstrap script. One manual chore remains: an engineer logs in to each new account and flips a switch in the IAM settings so the product can obtain identity tokens for calling Claude.

That switch is outbound web identity federation. It is off by default, applies at the account level, and is required for Workload Identity Federation to the Claude API through AWS STS. It can be enabled from code with `boto3`, so the script can do it:

```bash
python3 -c "import boto3; boto3.client('iam').enable_outbound_web_identity_federation()"
```

The call uses the `iam` client. An account where this step is skipped gets `OutboundWebIdentityFederationDisabledException` from `GetWebIdentityToken`. Each account also has its own STS issuer URL, which is registered with Anthropic as a federation issuer.